A patent research assistant on threads shows a pattern: finished prior-art analyses fail to deliver with a 404 after Claude has wrapped up its turn, and also in sessions that were restarted from a summary.

Both match known limits of message threads in the Claude Messages API. A late result, which is an async tool result sent after the call's first answer, is expected to return `thread_not_found` on a thread that starts at a `compaction` block. The error is also expected for a late result after a response that ended the turn, when the thread's `tools` has a server tool. In either case the app replays the conversation from its own copy in a new create request that includes the result. When a call is still running at a `compaction` block, the conversation should be sent without `thread`.